**Q: I maintain an MCP client. If the Progressive Disclosure group lands on a way of grouping tools, will I be forced to implement it? Can they change the protocol on me?**

On its own authority, the group can do neither. The MCP Progressive Disclosure Working Group, which explores how to organize Model Context Protocol primitives beyond flat lists, has no power to approve changes to the protocol. Whatever it recommends has to go through the SEP process. It also cannot issue implementation mandates: documenting a pattern is within its remit, but requiring a client or a server to behave in a specific way is not. A grouping pattern described by this working group therefore places no obligation on your client simply because the group wrote it up.